**Which ID goes in the cancel URL for a Claude dream? I have a memory store ID and a session ID lying around.**

Neither of those belongs there. The Claude API's Cancel a Dream endpoint, `POST /v1/dreams/{dream_id}/cancel`, takes exactly one path parameter, `dream_id`. It is a string holding the ID of the dream you want to cancel, and dream IDs have the form `drm_...`. A dream is the asynchronous job that reads a memory store and past sessions and writes a reorganized store, and the job has its own ID. In a shell script you would typically keep that value in a variable such as `$DREAM_ID` and build the URL as `https://api.anthropic.com/v1/dreams/$DREAM_ID/cancel`. The Dreams API is in research preview, so its shapes may change.